**Catching new flaws versus finding old ones with Claude Security in CI**

Stopping a vulnerability before it merges and finding one that already sits in the codebase are separate jobs. For the first, each pull request's changes are scanned and the outcome arrives as a review, followed later by suggested fixes. For the second, the entire repository is scanned on a schedule and the findings go into a job summary report. These are the pull request review and the scheduled scan of the GitHub Action for the Claude Security plugin for Claude Code (anthropics/claude-plugins-official), and they can be set up separately or together.